Serious violations of community standards, sustained inappropriate behavior among them, cost a person all interaction and public communication with the community for a specified period. While it lasts, contact with the people involved is forbidden in public and in private, and that includes unsolicited approaches to those enforcing the rules. A permanent ban may follow if these terms are broken. The Code of Conduct of the GitHub repository anthropics/claude-code-playground calls this third of its four levels Temporary Ban.